**Does order matter between deleting a Claude API user profile and updating the requests that still carry its ID?**

It does: move inference traffic off the ID first, and delete afterward. The steps depend on the end customer.

- **They're leaving:** stop sending the user profile's `uprof_` ID on their requests, then call `DELETE /v1/user_profiles/{id}`.
- **They asked for erasure but are staying:** create a new user profile, switch their requests to its ID, then delete the old one.

In the second case, if you offer that customer zero data retention (ZDR), review Anthropic's rules on replacing a user profile before doing any of it. Also check whether the old user profile is attached to a workspace before you switch IDs or delete. The delete can't be undone.